A customer-managed encryption key (CMEK) on Claude Enterprise takes effect up to a day after it is added. Data written before that point remains encrypted with Anthropic's key. Search indexes follow a related rule: content indexed before the key takes effect stays under Anthropic's key until it's updated or deleted, and revoking the customer's key doesn't lock it.